**How do I spot failed tool calls in Office agents traces?**

*Building a dashboard on our custom OpenTelemetry collector and I want a failure panel.*

Start with `tool.success`, a boolean on the `agent.tool_execution` span that Office agents emit for each tool call. When a call fails, the span also includes `tool.error_type`, the error classification. That attribute is present on failure only, and absent attributes are left off the span entirely, so don't expect a null value on successful calls.

For timing, use the span's events, which are timestamped markers: `tool_init`, `tool_run`, `tool_result` and `tool_error`. The `tool_error` event carries its own `error_type` attribute. Both Claude Enterprise organizations and direct-provider deployments (Amazon Bedrock, Google Vertex AI, gateway) can export this data to a custom collector.